While writing the laptop handbook for an organization with the HIPAA configuration, an IT lead leaves out Claude entirely, assuming Anthropic looks after whatever Cowork saves.

That assumption is wrong for Cowork (local mode), meaning Cowork sessions in Claude Desktop that run on a macOS or Windows computer instead of in the cloud. Cowork (local mode) stores task data on each member's computer, and securing and deleting that data is the organization's responsibility.

Automatic deletion covers only part of it. With the HIPAA configuration applied, Claude Desktop deletes task folders that stay inactive longer than `cleanupPeriodDays`, apart from those for background sessions that Dispatch created. It doesn't delete data kept between tasks such as memory and plugins, the `vm_bundles` disk images, the Cowork files folder, or folders a member connected to a task. The handbook needs to cover those locations.